# Troubleshooting: Compliance API returns 401 `authentication_error`

**Symptom.** A call to the Claude Compliance API made with a Compliance Access Key (`sk-ant-api01-...`) or a Console Admin API key (`sk-ant-admin01-...`) fails with 401. Resending the same request does not help. Read the message to see which of three cases applies.

## `API key is invalid.`

No usable key matches the value that your client sent. Truncation or alteration during storage is a typical reason. Compare what the client transmits with the secret you saved when the key was created. The full secret is displayed only once, so a faulty saved copy has to be replaced by creating a new key.

## `API key has been deactivated.`

The key was either disabled or deleted. Deletion is permanent, and the only remedy is a new key. A key that was merely disabled can be switched back on, in a place that depends on the key:

| Key | Where to re-enable it |
| --- | --- |
| Compliance Access Key | API settings page in claude.ai (**API** under **Organization settings**) |
| Console Admin API key | Admin keys page in the Claude Console (`platform.claude.com/keys/admin-keys`) |
| Key that works across all organizations, when the parent organization is enrolled in Centralized Management | API keys page of admin.claude.com, by a parent organization owner |

## `API key has expired.`

The expiration date of a Console Admin API key has passed. Create a new key. Compliance Access Keys are not created with an expiration date, so this message points to a Console Admin API key.

If you escalate to support, include the value of the `request-id` response header.